`AZURE_FEDERATED_TOKEN_FILE` holds the path where Kubernetes projects a service account token into an Azure Kubernetes Service (AKS) pod. It is part of Entra Workload Identity, the Workload Identity Federation path for AKS pods that call the Claude API by way of Microsoft Entra ID. Entra Workload Identity federates a Kubernetes service account with a user-assigned managed identity. The token in that file is signed by the AKS cluster's OpenID Connect (OIDC) issuer. Microsoft Entra did not issue it.